**Writing a helper that builds Claude image blocks from either a link or raw bytes. Which fields go in `source` for each case?**

The two shapes differ, and `type` tells them apart. In a Claude API image content block, a URL source has two fields: `type: "url"` and `url`. A base64 source has three: `type: "base64"`, `media_type` (for example `"image/png"`), and `data`, which holds the base64 string. So your helper supplies `media_type` only on the base64 branch. Here are both `source` values in TypeScript, where `imageData` is the encoded file:

```typescript
// URL: two fields
const urlSource = { type: "url", url: "https://example.com/image.png" };

// base64: three fields
const base64Source = { type: "base64", media_type: "image/png", data: imageData };
```

Either object becomes the `source` of a `{ type: "image", source: {...} }` block in a user message.